The `organization_id` parameter lets a parent-organization key name the child whose Access Transparency transparency log it wants to read through the Compliance API. This access has a condition: the named child organization must be enrolled. The transparency log is in beta and records Access Transparency events (`anthropic_access` and `cmek_preserve`) in append-only, signed form. An organization's log is created only when its first such event is recorded after enablement, and until then every transparency log endpoint returns `404` for it.